For a claude.ai or Claude Console organization's server-managed settings to apply in full on a managed machine, administrators running Claude Code v2.1.337 or later should include that organization in the same list of UUIDs that names the accepted Enterprise Admin Console organizations. That list is the managed key `allowedAdminConsoleOrgUUIDs`. The key refuses sign-ins to unlisted Enterprise Admin Console organizations, but claude.ai and Claude Console logins themselves stay unrestricted by it.